A call-center analytics product is about to double its customer base. The developer estimates that peak load will reach 4 million input tokens each minute and wants to know how much headroom AWS gives and whom to ask.

The default quota for Claude in Amazon Bedrock is 2 million input tokens per minute (TPM), so the estimate exceeds it. A customer can request up to 5 million input TPM and 500,000 output TPM without additional Anthropic approval. The 4 million figure falls within that range, and the developer should check expected output against the 500,000 figure too.

Request count is a separate limit. AWS enforces requests-per-minute (RPM) limits on the Bedrock side, and RPM adjustments go through AWS Support. If the product sends many short transcripts, the developer should plan for RPM alongside tokens.